Three tickets sit in Anneke's queue as organization administrator: adjust how much traffic a workspace may send, handle centrally controlled configuration for Claude Code, and work with storage held outside Anthropic. She wants to do all three from Python and needs to choose an SDK version.

The Admin API in the Anthropic Python SDK gained these capabilities in separate releases. Workspace rate-limit updates came in version 1.16.0 (2026-10-20). Claude Code managed settings came in version 2.11.0 (2026-11-19). External Storage came in version 2.13.0 (2026-11-23), where it was added to the Admin API beta, so that third ticket depends on a beta feature. Installing 2.13.0 or later gives Anneke all three.